**Briefing: reading the short Operations page from the top**

This briefing is for someone opening the short Operations page that the morning-plant-pulse skill in the Claude for Manufacturing plugin produces for a production day.

Safety comes straight after the header, and it is always there. It lists each machine to lock out, each diagnosis record that is safety-flagged or blocked for a missing flag, why a seized machine may be missing, and the standing lockout line (`lockout` in `compute-engine.md`). Its place above the freshness line matches the full Operations page. The reason is the safety rule in step 7 of the daily-production-report skill, which outranks every other ordering rule.

Third is the freshness line. It is a single line and not a table, unless sources disagree. Two conditions add wording. With no plant profile, the line ends "Times are plant local, assumed <zone>; no plant profile." When the day holds fewer shifts than most days, it says "Not a complete plant day: …" and gives the shifts that are in.

Today's decisions follows, with three decisions at most. An export failure ranks first, then the machine decision for the worst asset by downtime month to date, then a customer quality hold, then anything else by what is at stake. One line after the decisions names the fixes still waiting and links to the full page.

Five parts remain of the nine. Exceptions covers the whole data window, one card each. The Day / Week / Month control comes next, followed by "What this report can't show yet", which has exactly three items. Data problems and the Footer close the page.